# Describing work to Claude: format, tone and example

Claude Skills package a way of doing a task so that Claude applies it whenever the context matches. They need Code execution and file creation turned on. Creating one takes no technical background. A person picks a well-suited task and describes it, and Claude builds and structures the result into a properly formatted skill file. People who prefer to can write their own custom skills instead.

When Claude does the building, the description carries most of the weight. Three moves make it effective.

**Format.** Naming the format gives Claude the exact shape to fill in. A line such as "Three sections, wins, blockers, and priorities, each with at most three bullets" fixes the number of sections, their names and their length.

**Tone.** Setting the tone means stating who will read the output and how it should read. In "direct and factual, written for a manager to skim", the first half describes the style and the second half names the reader.

**Example.** One real output that the person was happy with tells Claude more about their quality bar than any description of that bar could. A single good example is what the description needs.

These three moves are useful outside skills as well. Whenever work that matters is handed to Claude, including a one-off request in a regular chat, it is worth naming the format, the tone and an example of what good looks like.